**Two levels of control on `mcp_toolset`**

The `mcp_toolset` entry decides which tools of a Model Context Protocol (MCP) server an agent in Claude Managed Agents (beta) can use. Its `default_config` object sets the default for the server's tools, and its `configs` array holds entries for individual tools:

```json
{
  "type": "mcp_toolset",
  "mcp_server_name": "github",
  "default_config": { "enabled": false },
  "configs": [{ "name": "get_issue", "enabled": true }]
}
```

A `configs` entry accepts `name`, `enabled`, and `permission_policy`, and nothing else. For `name`, use the bare tool name as the server reports it.